Timing Differences is Category 1 of the reconciling items in the `reconciliation` skill of Anthropic's finance plugin (anthropics/knowledge-work-plugins). It covers outstanding checks recorded in the general ledger (GL) and pending bank clearance, deposits in transit recorded in the GL and pending bank credit, in-transit transactions posted in one system but pending interface to the other, and transactions awaiting approval to post in one system. Such items should clear within the normal processing cycle, typically 1-5 business days, and no adjusting entry is needed.